A 90,000-token compaction trigger on Claude Haiku 5.5 saves money mainly by summarizing the conversation before prompts reach long context prices, which apply above 100,000 tokens. In Anthropic's cached Messages API sessions, counted from the request after the first compaction through the last compaction, a request cost $0.00605 USD at the default 150,000-token trigger and $0.00181 USD at 90,000. With every prompt priced at the rates for prompts up to 100,000 tokens, the default would cost $0.00206 USD per request, and the 90,000 trigger would save only 12%.